**Strings, JSON or console fields: which goes where**

JSON values appear in three places when configuring Claude Desktop on third-party (3P): the Linux file, a bootstrap response fetched from a bootstrap server, and an Admin API request. The first two are forms of configuration on the device, and the third belongs to the Enterprise Admin Console. String values, such as `"true"` for a boolean, go in a macOS profile or the Windows registry, which also accept native booleans and integers. Filling in fields on a page or importing a file are the other two ways to set values in the Enterprise Admin Console.